**What a pushed MCP event looks like on the wire**

A client reading a Model Context Protocol push stream sees SSE `data:` frames if the transport is Streamable HTTP, and newline-delimited JSON messages on stdout if it is stdio. Under SEP-3415, the Events extension proposal created 2026-10-05, the message that reports an actual occurrence, such as a new email, has six params: `eventId`, `name`, `timestamp`, `data`, `cursor`, and `_meta`, which holds the subscription ID of the `events/stream` request that opened the stream. The JSON-RPC method on these messages is `notifications/events/event`.